# Worked example: reading a tenant usage key's cost response

A script in Claude for Government used a tenant usage key (beta) to ask the Analytics API for October 2026 cost with `group_by[]=organization_id` and `ending_at=2026-11-01T00:00:00Z`. Here is a shortened response:

```json
{
  "data": [
    {
      "starting_at": "2026-10-01T00:00:00Z",
      "ending_at": "2026-11-01T00:00:00Z",
      "group": {
        "product": null,
        "model": null,
        "organization_id": "org_00000000-0000-0000-0000-000000000000"
      },
      "cost": {
        "currency": "USD",
        "amount": "43157.180000",
        "list_amount": "43157.180000",
        "requests": 4698
      }
    }
  ],
  "has_more": false,
  "next_page": null,
  "data_refreshed_at": "2026-11-07T00:00:00Z",
  "organizations": [
    {
      "id": "org_00000000-0000-0000-0000-000000000000",
      "name": "Field Services",
      "deactivated": false,
      "billing_account_id": "proc_00000000-0000-0000-0000-000000000000",
      "billing_account_name": "Operations",
      "included": true,
      "excluded_because": null
    }
  ]
}
```

**How much?** Because `amount` is in US cents, `43157.180000` is about $431.57, for 4,698 requests. Usage on Anthropic-managed tiers isn't part of that amount.

**Whose cost?** Matching `group.organization_id` to an `id` in `organizations` gives Field Services. Without grouping by organization, that field would be `null`. Field Services uses the Operations billing account today, but earlier usage may have been billed to another account.

**Is any organization missing?** The `organizations` list shows every organization the request covers, even those with no usage or that are excluded. An excluded one has `included` set to `false` and an `excluded_because` of `tenant_usage_keys_off` or `analytics_api_off`. Its usage never appears in `data`, so the lack of a row doesn't show that it spent nothing.

**Is October complete?** November 7 is after the `ending_at` that was sent, so every day in the range is included. `data_refreshed_at` is a midnight UTC, or `null` when no day in the range can be read yet. Figures for a day can still rise later, so save a copy of whatever you report.